**Decision guide: is your Inference hooks server ready for file checks?**

With file checks on, Inference hooks (Claude Enterprise organizations only) send a file frame to your AI security server, the HTTPS service that allows or denies each request. An Owner activates this with **Check files**. Answer these questions first.

**Does the server have file frame rules?** If not, wait. Servers are supposed to allow frame types they don't recognize, so an un-updated server approves every file. Deploy the rules first and have the Owner flip the setting afterward.

**Can large frames arrive in time?** Files use **File verdict timeout (ms)**, separate from the timeout for prompts and tool calls. It accepts 1 to 10,000ms and starts at 10,000ms. Because sending the frame is part of that budget, a big frame and a slow network link can together cause a timeout.

**Can prompt checks survive file failures?** They are not isolated. File, prompt, and tool call frames all feed one circuit breaker, so failing file frames can halt every kind of check. Only the **Test connection** prompt is left out of the count.

**Is the added wait acceptable?** Each checked upload holds for its verdict even in shadow mode, just as responses with tool call frames do under **Validate tool calls**. Enforcement already adds a round trip to every governed request, so load-test before a large rollout.

**Are unfamiliar values handled?** Apply these defaults:

| Unrecognized value | Treat as |
| --- | --- |
| `sensitivity_labels` object's `type` | `not_checked` |
| `content` object's `type` | `not_sent` |
| `reason` | `null` |
| `source.client` | `null` |